Changing a single word, correcting a number, or adjusting the timing of an animated explainer remains possible when the animation exists as code. Anthropic gives this as the reason such edits stay open in Claude Motion, the beta announced on October 8, 2026, in which Claude animates text, charts, shapes, and images by writing code.